**Summarizing summaries: how text larger than the context window gets through Claude**

Legal work often brings long documents, or many related ones at once, that surpass Claude's context window. Meta-summarization is a chunking method for this case. The text is broken into smaller chunks, each chunk is summarized separately, and those summaries are combined into one summary of the whole.

This Python SDK version uses Claude Opus 5.6 and shortened prompts:

```python
import anthropic

client = anthropic.Anthropic()

def chunk_text(text, chunk_size=20000):
    return [text[i : i + chunk_size] for i in range(0, len(text), chunk_size)]

def summarize_document(text, details_to_extract, model="claude-opus-5-6", max_tokens=16000):
    details = "\n".join(details_to_extract)
    response = client.messages.create(
        model=model,
        max_tokens=max_tokens,
        messages=[{"role": "user", "content": f"Summarize, focusing on:\n{details}\n\n{text}"}],
    )
    return next(block.text for block in response.content if block.type == "text")

def summarize_long_document(text, details_to_extract, model="claude-opus-5-6", max_tokens=16000):
    details = "\n".join(details_to_extract)
    chunk_summaries = [
        summarize_document(chunk, details_to_extract, model=model, max_tokens=max_tokens)
        for chunk in chunk_text(text)
    ]
    prompt = f"""Combine these into a coherent overall summary:
    <chunked_summaries>
    {"".join(chunk_summaries)}
    </chunked_summaries>
    Focus on:
    {details}"""
    response = client.messages.create(
        model=model,
        max_tokens=max_tokens,
        system="You are a legal expert that summarizes notes on one document.",
        messages=[{"role": "user", "content": prompt}],
    )
    return next(block.text for block in response.content if block.type == "text")
```

`chunk_text` slices by characters, 20,000 at a time. `summarize_long_document` passes every slice to `summarize_document()` and finishes with a single `client.messages.create` call that merges the results. Both summarizing functions return the text of the first block in `response.content` whose `type` is `"text"`.

A document that fits within the context window does not strictly need this treatment. The technique becomes essential when a document exceeds the window or when multiple related documents are summarized together. It can pay off on shorter inputs too, because the final summary often includes important details that a single-summary approach missed.